**Q: Which stack works out of the box with the riv2025-long-horizon-coding-agent-demo pipeline? And what if I want Next.js?**

According to `BUILD_PLAN_TEMPLATE.md` in `anthropics/riv2025-long-horizon-coding-agent-demo`, the existing CI/CD pipeline natively supports a React + Vite frontend with its build output in `dist/`, an AWS Lambda + API Gateway backend, DynamoDB for persistence, and CDK for infrastructure. The template, which guides the writing of a project's `BUILD_PLAN.md`, leaves room for other choices. It names Next.js, PostgreSQL and ECS as examples of a different stack, and says a plan that chooses one should note which workflows or IAM policies would need adjustment. The repository is an archived AWS re:Invent 2025 demo and is no longer maintained.